Owen likes the dark look of Claude Code but wants a purple prompt accent and a brighter red for errors. He plans to share the result through his plugin and doesn't want to start from a blank palette.

A Claude Code plugin theme is a JSON file with a `name`, a `base` preset, and `overrides` that recolor parts of that preset. He saves this as `themes/dracula.json` in the plugin:

```json
{
  "name": "Dracula",
  "base": "dark",
  "overrides": {
    "claude": "#bd93f9",
    "error": "#ff5555"
  }
}
```

Here `base` selects the dark preset, the `claude` override recolors the prompt accent, and the `error` override recolors error text. Once the plugin is loaded, the theme appears in `/theme` under its `name`, Dracula. The format is the same one users write in `~/.claude/themes/`.